**Commenting on and discussing notes in MeisterTask through an AI assistant**

Comments on notes are handled by `mt_notes_comments_create`, `mt_notes_comments_update`, and `mt_notes_comments_delete`. Discussions on notes have a separate trio, made up of `mt_notes_discussions_create`, `mt_notes_discussions_list`, and `mt_notes_discussions_resolve`. These six tool names are part of the list published in the Claude marketplace for the MeisterTask MCP server, which lets an authorized AI assistant act on a workspace in the MeisterTask work management platform.